**Q: Just checking my understanding: in Zoom Meeting SDK for Windows Custom UI, the big "current speaker" view switches people automatically, so I don't have to give it a user ID?**

That's right. The partner-built Zoom plugin in anthropics/knowledge-work-plugins says the active speaker element, `VideoRenderElement_ACTIVE`, auto-follows whoever is currently speaking and needs no subscription to a specific user. You call `Start()` to begin it and `Stop()` to pause it.

Create it on the video container, cast it to `IActiveVideoRenderElement*`, then position, show and start it:

```cpp
IVideoRenderElement* pElement = nullptr;
pContainer->CreateVideoElement(&pElement, VideoRenderElement_ACTIVE);
IActiveVideoRenderElement* pActive = dynamic_cast<IActiveVideoRenderElement*>(pElement);
pActive->SetPos(rect);
pActive->Show();
pActive->Start();
```

`CreateVideoElement` fills in a general `IVideoRenderElement*`, and the `dynamic_cast` turns it into the active speaker interface on which the remaining calls are made.